Beyond writing posts, the Social Media & Scheduling - Automations.app plugin in the Claude marketplace handles scheduling, export, and tracking, according to its listing. It builds a social scheduling calendar, and it exports a CSV (comma-separated values) file that the listing calls "review-ready." The plugin also tracks three measures: clicks, signups, and sales.